After booking a client's Square activity into QuickBooks Online or Xero, an accounting firm may want to check how the booked amounts compare with the totals Square reports, and to learn what was held back and for what reason. A user can ask Claude for exactly that comparison. The task is called tying out, and it is a function of the NumbersGame MCP Square plugin, also known as Numbers Game – Square.